Two needs map to two AWS services when you use the beta of Claude Managed Agents on Amazon Bedrock. To have sessions begin on a schedule, use Amazon EventBridge Scheduler. To have the agent's built-in tools execute in your AWS account, with a separate container per session, use Amazon Bedrock AgentCore Runtime.